**The `APIKey` object returned by Revoke API Key**

`APIKey` is the object that the Claude API's Revoke API Key endpoint (`POST /v1/organizations/api_keys/{api_key_id}/revoke`) returns on a successful 200 response. The example response contains eleven fields: `id`, `created_at`, `created_by`, `expires_at`, `key_type`, `name`, `partial_key_hint`, `principal`, `scope`, `status` and `type`. The `type` field has the value `"api_key"`. The revocation behind this response is permanent and can't be undone.